**Q: In the litigation-legal `/chronology` skill, any uncertain privilege call lands in `priv: review`, doesn't it?**

Not quite: uncertain calls default to `priv: flag`. These flags apply under the B-mixed privilege posture, used for mixed or unscreened documents. In Anthropic's skill, `priv: flag` marks material that is confidently or likely privileged, such as communications with counsel, work-product memos, privileged drafts and joint-defense material. It also takes anything uncertain, including a close dominant-purpose call, borderline litigation contemplation or mixed content.

`priv: review` covers a different problem, where the call could not be made at all. Examples are a document with no sender or recipient metadata, or one that is unreadable.